**One step of our agent's work seems to burn far more tokens than the rest. In Go, where do I read tokens per inference call instead of the session total?**

Listen for `span.model_request_end` on the Claude Managed Agents (beta) event stream. That event marks a completed model inference call and holds its token counts in `model_usage`, which the Go SDK names `ModelUsage`. C# uses the same `ModelUsage` spelling, while Java and PHP use `modelUsage`.

Its counterpart, `span.model_request_start`, signals that the call has begun. Both are span events, observability markers that wrap activity for timing and usage tracking. The session total you already have is a different thing: `session.usage` is a snapshot of the session's cumulative usage and tracked list cost.